**Q: I never set effort on Claude Sonnet 4.6 because defaults are usually the recommended choice. Responses feel slower than I expected, though. Should I set it?**

Yes. Claude Sonnet 4.6 defaults to `high`, but the recommended level is `medium`, and setting effort explicitly avoids unexpected latency. Effort controls how many tokens the model spends. `medium` gives most applications the best balance of speed, cost and performance, including agentic coding, tool-heavy workflows and code generation. With the Python SDK, add this to `client.messages.create`:

```python
output_config={"effort": "medium"}
```

Pick `low` for high-volume or latency-sensitive workloads such as chat and non-coding uses. Keep `high` for complex reasoning where quality matters more than speed or cost, and use `max` when you need the highest capability with unconstrained token spending.